If a chat, file or artifact ID that worked earlier stops resolving in the Claude Compliance API, the content has usually been removed. The possible causes are a Compliance API delete call, which is permanent, a retention policy, or, for files and artifacts, a user deleting the chat in claude.ai. An ID that never existed gives the same result: a 404 whose message names the resource or its type. "Usually" matters here, since in the new projects experience a 404 can occur while the content remains.